**Warm clone got slower after enabling the Anthropic git proxy**

*We added `--use-anthropic-git-proxy` and startup stopped being near-instant. Is the runner throwing away our clone and recloning?*

No, it still fetches into the existing clone. What changed is the step afterward. With `--use-anthropic-git-proxy`, a Claude Code self-hosted runner (public beta on Team and Enterprise plans) sanitizes the clone's `.git/` directory before each session. It keeps the object store and the shallow state but deletes the index. Without an index, each session begins with a full working-tree checkout rather than the near-instant reset you had before. Your pre-warmed clone therefore still saves the download, but not the checkout. Note one more limit: submodule pre-warms aren't supported under the proxy.